**Q: I don't want Claude writing a whole clinical trial protocol around an endpoint we might drop. How do I make it stop and check with me first?**

Build the pause into the prompt. Ask Claude to vet the endpoint before drafting and then to wait for you:

```
Our planned primary endpoint is [endpoint]. Before you draft, check it against similar trials and FDA guidance. List any risks and alternatives, and cite your sources. Then wait for me to confirm the endpoint and sample size assumptions.
```

Claude can then compare your planned primary endpoint with similar trials and FDA guidance and list risks and alternatives. Once you confirm the endpoint and the sample size assumptions, it can draft the protocol in your company's template. Claude may miss relevant FDA documents, so run your own search of the guidance too.